Some pipelines aim to ingest each activity with as little delay as possible and never fetch again a page they have finished. If such a pipeline also has somewhere durable to save a position marker from one run to the next, the better match on Claude Platform's Compliance API Activity Feed is cursor-driven incremental reading. The other supported pattern, window polling over time ranges, suits fixed schedules and stateless workers instead.